Every semester, a family court clinic's new students ask where to find the court's self-help forms. Their supervisor is tired of repeating the answer and wants the drafting tools to know it.

The local rules step of `/legal-clinic:build-guide`, a skill in the legal-clinic plugin of the anthropics/claude-for-legal repository, captures this. It asks: "What court(s) does your clinic practice in? Any local rules or forms students need to use?"

The state and primary court are already set at cold-start, the plugin's setup interview, under `## Jurisdiction` in the plugin's `CLAUDE.md`. This step is therefore for rules and forms specific to a practice area. The skill's examples include "Housing Court standing order on summary process answers" and "Family Court self-help center forms and where to find them." Claude is told to offer to capture a short list of pointers that student-facing skills should use when drafting or advising.